The Claude Agent SDK is Anthropic's software development kit containing the same underlying technology that powers Claude Code, Anthropic's coding agent. JetBrains, the maker of IntelliJ IDEA and PyCharm, used this SDK to build Claude Agent, a coding agent that runs natively inside JetBrains IDEs. Claude Agent and Claude Code therefore share a technical foundation.